The duplicate-entry error of server-side fallback, the Claude API beta (`server-side-fallback-2026-07-01`) that retries refusals on other models, is a 400 `invalid_request_error` with this text:

```text
`fallbacks[{index}].model` '{entry}' duplicates an earlier entry in the fallback chain.
```

It appears when two entries in the `fallbacks` list resolve to the same model. Delete either one of the pair and send the request again.